**Q: Quickest way to check that the claude-quickstarts Cloudflare Worker demo works end to end?**

Create a session with the `ant` CLI and watch the Worker's logs. From the `cloudflare-worker` directory of the self-hosted sandbox demos, read the agent and environment IDs from the lockfile, start a session with an initial user message, and tail the logs:

```sh
lock=../webhook-demo/claude-lock.json
agent=$(jq -r '.resources["./agents/webhook-demo.md"].id' "$lock")
environment=$(jq -r '.resources["./environments/webhook-demo.yaml"].id' "$lock")
ant beta:sessions create --agent "$agent" --environment-id "$environment" \
  --initial-event '{type: user.message, content: [{type: text, text: "Write hello.txt, read it back, then grep it."}]}'
npx wrangler tail
```

In the `npx wrangler tail` output, expect `[webhook] polled work=...` first and then `[runner] dispatched tool=write ...` as the runner handles the agent's tool call.